**Q: I assumed any Claude model that accepts system messages mid-conversation can also change effort through one. True?**

No, the list is narrower. Per-message effort is a `role: "system"` message with `content: []` and `output_config: {effort: ...}`, and it needs the beta `mid-conversation-output-config-2026-07-01`. These models support it:

- Claude Fable 5.2 and Claude Fable 5.1
- Claude Mythos 5.2 and Claude Mythos 5.1
- Claude Opus 5, Claude Opus 5.6 and Claude Opus 5.5
- Claude Sonnet 5.6 and Claude Sonnet 5.5
- Claude Haiku 5.5, with thinking on

Claude Opus 4.8, Claude Fable 5 and Claude Mythos 5 accept mid-conversation system messages but aren't on this list. Check your platform's support as well.